Claude Code 2.1.273 reverted a permissions change made in version 2.1.268. That earlier change had checked Read and Edit deny rules on Bash lines that the permission checker can't analyze, such as lines using `eval` or `env -C`. After the revert, commands like the one below prompted the user again instead of being denied:

```bash
time -p make build
```